At a planning meeting, a biostatistician asks why the team chose a randomized design with this comparator, and whether anyone looked at how earlier attempts went.

The clinical-trial-protocol skill in Anthropic's healthcare plugin closes the protocol's Background (Section 2.2) with two subsections of about 50 lines each that respond to this. In D, Rationale for Current Study Intervention, Claude explains biological plausibility, the supporting evidence, and what is novel (first in indication, new dose or regimen, new population). It also justifies the design: RCT (randomized controlled trial) versus single-arm, comparator choice and duration.

In E, Similar Clinical Trials and Lessons Learned, Claude identifies 3-5 trials from the skill's Step 1 research by NCT number, title, sponsor, design, N and key results. It states what they teach and how the current study differs. The generated protocol does not substitute for professional biostatistician review.